A Ruby gem update is pending for a real-estate listing agent, and the new release sends API version `2026-10-21`. The agent's long sessions have relied on the SDK shrinking the conversation on the client side, and the developer wonders whether that setting survives.

It doesn't. The old client-side compaction option of the tool runner (the beta SDK helper that automates Claude's tool loop) is gone from the Ruby and TypeScript releases that send API version `2026-10-21`, and from Python SDK 1.0.0.

The replacement for her agent is server-side compaction: the beta `compact-2026-01-12` with a `compact_20260112` edit in `context_management`. On-demand compaction is the other route, through `compact_before_next_turn()` in `anthropic` 1.7.0 and later or `compactBeforeNextTurn()` in `@anthropic-ai/sdk` 0.127.0 and later. Those two methods need the beta `compact-2026-09-04` instead.